**Claude Code plugins and code execution**

A Claude Code plugin is an add-on that you install into Claude Code from a marketplace, the catalog that Claude Code fetches plugins from. Once installed, a plugin can execute arbitrary code on your machine, and that code runs with your user privileges. Because of this reach, you should review every plugin before you install it. The advice applies both to an individual deciding whether to add a plugin and to someone who vets tools before a team is allowed to use them.